**Our install pointed at the wrong Claude Enterprise MCP tunnel for a bit. Now that it's fixed, can our Owner just revoke everything listed on that other tunnel?**

No. That tunnel may have installs of its own, and any token or certificate authority (CA) that one of them still uses must be left in place. Revoking a CA that an install uses makes that install's requests fail immediately, until an Owner adds it back or the CA is replaced.

Two rules bound the cleanup after correcting a domain or ID. CA revocation happens only on the wrong tunnel, never on the correct one. Anything the wrong tunnel's installs still depend on is kept. On a research preview tunnel, the procedure applies from release 3.0.0.